**Dead ends are noise, right? I planned to have Claude Fable 5.1 drop failed attempts when my app compacts the history and keep only what worked.**

Keep them. The recommended prompt for client-side compaction (your code replacing a long history with a summary) lists six things to preserve, and the first three cover exactly this history:

```text
(1) any difficulties or problems that came up, and how they were handled or resolved; (2) any possibilities, options, or approaches that were raised, tried, or set aside, and why; (3) anything that was asked for, decided, agreed, ruled out, or established as a preference, constraint, or boundary — stated exactly;
```

An abandoned approach therefore stays in Claude Fable 5.1's summary together with the reason it was abandoned, and a problem stays with its resolution. Item three adds a precision requirement: requests, decisions, and boundaries are stated exactly, not loosely paraphrased.